The quarterly training tally at a translation bureau comes out lower than the project managers expect. Its script counts a Claude Academy course as finished only when the member's record shows a badge date.

Badges and completion are separate in the Admin API's enrollments, each of which is one member's record in one course. Some courses have no badge, and a badge can be deleted or revoked, so counting badges misses finished courses. Test `status.type` for completion, and read `badge_issued_at` only to learn whether and when the member got the course's badge. In Python:

```python
import anthropic

client = anthropic.Anthropic()

finished = 0
for enrollment in client.organization.academy.enrollments.list(
    order_by="updated_at", order="asc", limit=1000
):
    if enrollment.status.type == "completed":
        finished += 1
```

The bureau must be a Claude Enterprise organization without HIPAA readiness enabled, and its Enterprise Admin API key needs the `read:academy` scope.